**Q: Zoom sends each webhook event exactly once, so I can skip deduplication, right?**

Don't build on that assumption. The webhooks preflight runbook in the Zoom plugin, from Anthropic's knowledge-work-plugins repository, says to treat webhook delivery as at-least-once, meaning the same event may reach you more than one time. Its retry and idempotency guardrail tells you to deduplicate by event ID, timestamp or resource key, and to do so before any side effects take place. It also says to keep handlers safe to re-run. If you already see duplicate events, the runbook's decision tree attributes them to missing idempotency or to delayed responses.